# Worked example: triaging a connection failure in an MCP SDK

A user opens an issue in a Model Context Protocol (MCP) SDK repository with the title "client doesn't work" and no further detail. The maintainer triages it, which under the MCP SDK tier rules means labeling the issue and deciding whether it is valid, not resolving it.

**First pass.** The report says that something isn't working, so the type label is `bug`. It gives the maintainer nothing to run or test, so the status label is `needs repro`, which marks an issue with insufficient information to reproduce it. The maintainer asks for steps. Priority labels go only on actionable issues, and the maintainer judges that nothing can be acted on yet, so none of `P0`, `P1`, `P2` or `P3` is added.

**Second pass.** The user replies with steps, and the maintainer confirms that the SDK fails to establish a connection. Since an issue carries one status label, `needs repro` is replaced with `ready for work`, the label for an issue with enough information for someone to start.

**Priority.** The maintainer now checks the failure against the definition of a core functionality failure, which is one that prevents basic MCP operations. Those operations are connection establishment, message exchange, and use of the core primitives (tools, resources and prompts). Connection establishment is on that list, so the issue qualifies as `P0`.

The final labels are:

```text
bug
ready for work
P0
```